**Am I paying the cache write premium again every time my cached prompt gets renewed?**

*I'm new to prompt caching on the Claude API. Entries expire after a time-to-live (TTL), but mine seems to survive all afternoon, so I assume something is billing me for renewals.*

No renewal fee exists. When a request reads a cached prefix, that read resets the entry's timer, and the reset adds nothing to the cost of the read itself. Both TTL options behave this way:

```json
"cache_control": {"type": "ephemeral"}              // 5-minute TTL (default)
"cache_control": {"type": "ephemeral", "ttl": "1h"} // 1-hour TTL
```

Your entry lasts all afternoon because each hit arrives before the timer runs out and starts it over. Note that the new lifetime counts from the start of the request that did the read.